**Q: Built-in slash commands in Claude Code only run when a person types them, right? The model has no way to trigger `/review` itself?**

That stopped being true in Claude Code 2.1.108. Starting with that release, the model can discover and invoke built-in slash commands through the Skill tool. The release notes give `/init`, `/review` and `/security-review` as examples of commands that became reachable this way. A second slash command change shipped in the same version: `/undo` became an alias for `/rewind`, so typing either name runs the same command.